**I have a spend limit ID from a report row. How do I see the actual limit behind it?**

In the Claude Enterprise Admin API (public beta, for Enterprise organizations with usage credits enabled), call `GET /v1/organizations/spend_limits/{spend_limit_id}` with the ID, which starts with `spl_`. You get back one SpendLimit object, the configured limit at a single scope level. The call is meant for inspecting the row named in a SpendSummary's `spend_limit_id` (a SpendSummary is the computed per-member report row) or referenced in a POST response.

```bash
curl "https://api.anthropic.com/v1/organizations/spend_limits/spl_01AbCdEfGhIjKlMnOpQrSt" \
  -H "x-api-key: $ANTHROPIC_ADMIN_KEY"
```

Your Admin API key needs the `read:spend_limits` scope. If that ID isn't found in your organization, the response is a 404.